A museum is piloting Claude in a single Slack channel while keeping it off in the rest of the workspace. The developer assumes that overriding one value means copying the workspace's whole configuration into the pilot channel.

The Claude Tag API (beta, Claude Enterprise organizations only) inherits each setting on its own, so no copying is needed. A channel can switch Claude on inside a workspace that switches it off and still take the workspace's model. With Update Slack Workspace, the developer sends:

```json
{"settings": {"enabled": false, "model": "opus"}}
```

With Update Slack Channel, the pilot channel gets only:

```json
{"settings": {"enabled": true}}
```

Claude is on in the pilot channel because the channel is the nearest level for `enabled`. The channel stores no `model`, so `opus` comes from the workspace.